# How to set up a workspace and populate it with the Anthropic TypeScript SDK

The Anthropic TypeScript SDK manages an organization's workspaces through the beta resource `client.beta.organization.workspaces`. In the code below, `client` is an SDK client, `workspaceID` identifies the workspace, and each `...Params` variable stands for the request parameters object of that call.

**1. Create the workspace.** `create` sends POST /v1/organizations/workspaces and returns a `BetaWorkspace`.

```ts
const workspace = await client.beta.organization.workspaces.create({ ...createParams });
```

**2. Add a person.** Users join through the `members` sub-resource. The call goes to POST /v1/organizations/workspaces/{workspace_id}/members and returns a `BetaWorkspaceMember`.

```ts
await client.beta.organization.workspaces.members.add(workspaceID, { ...memberParams });
```

**3. Add a service account.** Service accounts have a sub-resource of their own, `serviceAccounts`, which posts to /v1/organizations/workspaces/{workspace_id}/service_accounts and returns a `BetaServiceAccountWorkspaceMember`.

```ts
await client.beta.organization.workspaces.serviceAccounts.add(workspaceID, { ...accountParams });
```

**4. Check the result.** A GET on each of those two paths lists what was added. `members.list(workspaceID, { ...params })` gives a `BetaWorkspaceMembersPage`, and `serviceAccounts.list(workspaceID, { ...params })` gives a `BetaServiceAccountWorkspaceMembersPageCursor`.

**5. Read or change the workspace later.** `retrieve(workspaceID, { ...params })` is a GET on /v1/organizations/workspaces/{workspace_id}, and `update(workspaceID, { ...params })` is a POST to the same path. Both return a `BetaWorkspace`. To see the organization's workspaces, call `list({ ...params })`, which sends GET /v1/organizations/workspaces and returns a `BetaWorkspacesPage`.

**6. Retire it.** The workspaces resource offers create, retrieve, update, list and archive, and it has no delete method. Archiving posts to /v1/organizations/workspaces/{workspace_id}/archive and returns the `BetaWorkspace`.

```ts
await client.beta.organization.workspaces.archive(workspaceID, { ...archiveParams });
```